The `Status` field in the header of a SEP, a proposal file for the Model Context Protocol (MCP), records which state the proposal is in. SEP-1850, the MCP process proposal created on 2025-11-20, lists eight possible values:

```markdown
- **Status**: Draft | In-Review | Accepted | Rejected | Withdrawn | Final | Superseded | Dormant
```

A file carries one of them. SEP-1850 itself holds the value Final and is preserved as a historical record of the design as it was accepted, without later protocol changes.